Checkly MCP is the official MCP (Model Context Protocol) server from Checkly. In the Claude marketplace it appears as a plugin titled "Checkly", under the identifier `checkly-mcp`, with an "Add to Claude" link. The listing sums up the plugin in one line: "Access and manage your monitors, tests, alerts, and status pages." Those four kinds of Checkly resources are what a user can reach and manage from Claude through the server.